# Runbook: handling responses in a Claude Tag settings sync job

This runbook covers a job that pushes Slack channel settings through the Claude Tag API. The API is in beta under the header `experimental-claude-tag-2026-10-21` and serves Claude Enterprise organizations only. The job writes `model` and `environment_id`, the setting that decides where sessions run. That setting takes the ID of an active environment (`env_`) or of a self-hosted runner pool (`ccpool_`).

**`404` after writing `environment_id`.** Your organization doesn't have that environment or pool. Look for a typo or an ID that belongs to another organization.

**`400` after writing `environment_id`.** An archived environment produces this status. Choose an active one. Restricted pools follow separate rules, so treat them as their own case.

**After any refused value.** Mark the whole request as not applied. One refused value means that the API stored no setting from that request, including the valid ones. Fix the value and send all the intended settings again. If the request was Set Up Slack Channel, a channel that it set up stays set up.

**`409` conflict.** The API can return this when another change is made while your request runs. It usually means that no setting was stored, but "usually" is not a guarantee, so read the channel's current values before you decide what to send next.

**A successful read that looks healthy.** Don't treat it as proof that the environment is still active or the model still usable. The API checks `model` and `environment_id` only at write time. If either one changes afterward, responses keep returning the stored value, so the job needs its own record of retired environments and models.